Strict schema validation is house style at a payroll software vendor: any JSON field that isn't declared causes a rejection. A developer is about to apply the same rule to the JWTs that arrive at the token endpoint on behalf of customers' agents.

Workload authorization grants from Claude Managed Agents call for a different rule. A grant is a short-lived JWT that Anthropic sends to identify an agent and its organization, and the feature is in beta with access by request. The authorization server should ignore any claims it doesn't recognize. The developer configures the parser to skip unknown claims while still running every required check on known values, including `iss`, `aud`, `nbf`, `exp` and `jti`. An unfamiliar claim alone is no reason to refuse the token.